**Comparison: files, visual content, artifacts and Cowork in Claude**

Claude produces several kinds of output besides conversational text. The table sets them side by side for members of a Claude Enterprise organization.

| Need | Feature | What it covers |
|---|---|---|
| An office document | File creation and editing | Word docs, spreadsheets, presentations and other file types |
| Something to view or interact with | Visual and interactive content | Charts, diagrams and interactive web apps |
| Work carried out in agent mode on the desktop | Cowork | Creating files, running code and automating workflows |
| A consistent tone | Custom styles | Response styles such as formal, casual, concise or detailed |

File creation and Cowork overlap, since both can result in a file. Cowork is the desktop agent mode, and it goes further by also running code and automating workflows. A single budget spreadsheet needs only file creation, whereas a workflow to be automated points to Cowork.

Artifacts are content that Claude makes and that members can edit and share, and they carry organization-level rules. On Team and Enterprise plans, admin settings decide which templates are available to members and who is allowed to share outside the organization. A member who plans to send an artifact to an outside partner should confirm that the settings permit it.

Custom styles shape how responses read. Users create and apply them as part of Claude's personalization features, which also include memory, a preferred name and language settings.